# Code Review: Porting a List Sessions Call to Claude Platform on AWS

**Change under review:** a shell script that lists Managed Agents sessions through List Sessions (`GET /v1/sessions`, a beta endpoint of the Claude API) is moving from `api.anthropic.com` to Claude Platform on AWS. The author submitted this version:

```bash
curl https://aws-external-anthropic.$AWS_REGION.api.aws/v1/sessions \
    -H 'anthropic-version: 2026-10-21' \
    -H 'anthropic-beta: managed-agents-2026-04-01' \
    -H "Authorization: Bearer $ANTHROPIC_API_KEY"
```

**Comment 1, the version and beta headers: approved.** `anthropic-version: 2026-10-21` and `anthropic-beta: managed-agents-2026-04-01` carry over unchanged. The calls for `api.anthropic.com`, Claude Platform on AWS and Google Cloud (Anthropic managed) all send this pair.

**Comment 2, authentication: change requested.** The `Authorization: Bearer $ANTHROPIC_API_KEY` line belongs to the `api.anthropic.com` call. On Claude Platform on AWS, the request is authenticated by AWS SigV4 signing, which uses AWS credentials. Replace the line with curl's `--aws-sigv4 "aws:amz:$AWS_REGION:aws-external-anthropic"` and `--user "$AWS_ACCESS_KEY_ID:$AWS_SECRET_ACCESS_KEY"`.

**Comment 3, session token: change requested.** The `--user` option holds the key ID and the secret key. The AWS session token goes in a separate header, `x-amz-security-token`, with the value of `$AWS_SESSION_TOKEN`.

**Suggested revision,** which also adds the header that identifies the workspace:

```bash
curl https://aws-external-anthropic.$AWS_REGION.api.aws/v1/sessions \
    -H 'anthropic-version: 2026-10-21' \
    -H 'anthropic-beta: managed-agents-2026-04-01' \
    --aws-sigv4 "aws:amz:$AWS_REGION:aws-external-anthropic" \
    --user "$AWS_ACCESS_KEY_ID:$AWS_SECRET_ACCESS_KEY" \
    -H "x-amz-security-token: $AWS_SESSION_TOKEN" \
    -H "anthropic-workspace-id: $ANTHROPIC_AWS_WORKSPACE_ID"
```

Compared with the submitted script, the revision keeps the URL and the first two headers, drops the API key, and adds four lines.